**I wrote a Claude Code `PostToolUse` hook that parses `WebFetch` output. Sometimes it gets a short answer, sometimes the text of the page. Which should I code for?**

Code for both, because the result depends on who made the call. When the built-in `web-fetch` subagent calls WebFetch, your hook receives the page text. When Claude calls WebFetch itself, the result is an answer to the question Claude asked about the page.

Whether a session uses the subagent varies with the setup. It needs a claude.ai sign-in and Claude Code v2.1.287 or later, and it's off in environments such as Amazon Bedrock. Make the parser accept page text as well as answers.